**Reporting on one team when someone left it at noon**

An administrator at a university wants the admissions team's Claude artifact counts for a Tuesday. Her records hold only the group's plain UUID, and one staff member moved to another group halfway through that day.

The `rbac_group_id` filter on the Claude API's Get Artifact Activity endpoint (`GET /v1/organizations/analytics/artifacts`) handles both points. RBAC stands for role-based access control. The filter accepts either a bare group UUID or the tagged id, `rbac_group_...`, as emitted in responses and by the spend-limits API. It matches users who held the group at any point during the UTC day, which is called time-of-usage attribution. The person who moved therefore still matches the admissions group for that Tuesday.

```bash
curl -G https://api.anthropic.com/v1/organizations/analytics/artifacts \
    -H 'anthropic-version: 2026-10-21' \
    -H "Authorization: Bearer $ANTHROPIC_API_KEY" \
    -d 'date=2026-09-01' \
    -d "filter[]=rbac_group_id:$GROUP_ID"
```